**Questions about Claude API credentials for a team on AWS**

*Why does every call need a credential?*

A credential tells the Claude API who sent the request. The caller might be a person, or a service account, which is a named identity in an organization that isn't a person. For accounts and organizations in the Claude Console (`platform.claude.com`), code that calls Claude has four options: CLI sign-in, Workload Identity Federation, App Attest, and a Developer API key. Where the code runs decides which one fits.

*We call Claude through a cloud platform. Which of the four applies?*

Use the platform's own credentials instead. This holds for Claude Platform on AWS, Claude Models on Google Cloud, Claude in Microsoft Foundry, and both Amazon Bedrock paths.

*What are the two Amazon Bedrock paths?*

| Path | Identifier | Use it for |
| --- | --- | --- |
| Claude in Amazon Bedrock | `bedrock-mantle` | The Messages API at `/anthropic/v1/messages` |
| Claude on Amazon Bedrock | `bedrock-runtime` | The `InvokeModel` and `Converse` APIs, and SDK clients such as `AnthropicBedrock` |

The product names differ by one word, so the identifiers are the easier way to tell them apart. An application built around `Converse` belongs on `bedrock-runtime`.

*One of our third-party tools has a field for an API key and uses our Claude Console organization. What goes there?*

That field takes a Developer API key, a secret that you create and send with each request. It is also the right choice on a server that has no identity provider, meaning no service that gives the workload a signed token saying what it is. A Developer API key reaches one workspace or several. The Claude Console labels it simply "API key" and lists these keys on its **API keys** page.